An architecture group has Claude Enterprise, with a parent organization and a child organization for each regional office. An IT developer must produce one monthly view of Claude consumption across all the offices.

The Usage and Cost Analytics API, in beta, provides the figures. Claude Enterprise organizations authenticate to it with a key that has the `read:analytics` scope. Getting one takes two steps in claude.ai, both done by the primary owner: turn on the Analytics API, then create the key there.

Where the key is created matters for this report. To cover a parent organization's child organizations, the `read:analytics` key must be created at the parent organization level. The developer asks the primary owner for such a key, sets it as `ANTHROPIC_API_KEY` for the SDK or `ant` CLI, and queries `GET /v1/organizations/analytics/usage` and `GET /v1/organizations/analytics/cost`.